**Email address or account number: which label to send**

An escape-room company gives players hints through Claude and wants to filter its traces by customer. The developer has both an email address and an internal account code for each booking and has to pick one.

The account code is the one that works. OpenTelemetry baggage, a set of key-value pairs carried in a request's W3C `baggage` header, is how the label travels. When a request includes a `user.id` baggage entry, the Claude API sets `user.id` on its own spans for that request.

Send an opaque value such as `"4f2a"`. To protect user privacy, the API drops any `user.id` that contains an email address, so the email option would leave the attribute empty. Organizations that have a HIPAA or FERPA data-handling restriction with Anthropic get no `user.id` on API spans at all.